**Archiving a session to release its volume**

Archiving is how an operator frees the `/workspace` volume of one particular session in self-hosted Claude Managed Agents on Kubernetes. Wait for the session's turn to end, then archive it. The dispatcher, the component that gives each session its sandbox pod, usually deletes the volume within about 5 minutes. Archiving is more dependable than `dispatcher.retentionDays` for this job, since the dispatcher can hold a volume beyond the number of days set there.